Adspirer Ads Agent, an ad management plugin in the Claude marketplace, provides 91 tools. They span four kinds of advertising work: keyword research, campaign creation, performance analysis and budget optimization. Every one of the tools is accessible conversationally, so a user reaches them by asking in natural language for the work to be done.